**Annotated Listing: A Ticket Classification Request to Claude Haiku 5.5**

The Python SDK lines below come from Anthropic's ticket routing example for the Claude API. They assume a string named `classification_prompt`, which contains a customer's support ticket and asks Claude to reply with a one-sentence summary in `<summary>` tags and a category label in `<intent>` tags.

```python
import anthropic

client = anthropic.Anthropic()                                        # (1)
DEFAULT_MODEL = "claude-haiku-5-5"                                    # (2)

message = client.messages.create(
    model=DEFAULT_MODEL,
    max_tokens=2048,                                                  # (3)
    output_config={"effort": "low"},                                  # (4)
    messages=[{"role": "user", "content": classification_prompt}],    # (5)
    stream=False,                                                     # (6)
)

summary_and_intent = next(
    (block.text for block in message.content if block.type == "text"), ""
)                                                                     # (7)
```

1. This line creates the Claude API client instance.
2. `claude-haiku-5-5` identifies Claude Haiku 5.5, and the constant supplies the `model` argument of the request.
3. The example sets `max_tokens` to 2048.
4. Low effort is requested through the `output_config` parameter, whose value is a dictionary with the key `effort`. Claude Haiku 5.5 handles simple, high-volume work such as classification at this level.
5. One message with the `user` role carries the entire prompt.
6. Streaming is off. The summary and the intent are pulled out of the complete response in one pass, so the code waits for all of it.
7. The reply's `content` is a series of blocks, each with a `type`. The generator keeps only blocks of type `text`, and `next()` takes the first of them. Blocks of another type, such as `thinking`, are passed over. Should no text block exist, the second argument makes the result an empty string.